An editor curious about where a reviewer's margin notes and struck-out words actually live inside a Word file finds the answer in the docx skill, an example in Anthropic's guide "How to create Skills." The skill tells Claude that a .docx file is essentially a ZIP archive holding XML files and other resources that can be read or edited. Its key parts are:

- `word/document.xml`: the main document contents
- `word/comments.xml`: comments referenced in document.xml
- `word/media/`: embedded images and media files

Tracked changes are marked with tags: `<w:ins>` for insertions and `<w:del>` for deletions. So the reviewer's notes sit in `word/comments.xml`, a struck-out word is wrapped in `<w:del>`, and an added one in `<w:ins>`. The skill says to unpack the document to read this raw XML.